A game studio's build engineer, Tomasz, switched off his agent's tools by default during a trial. To bring them back, he plans to delete the line from his Terraform file and wonders whether that will be enough.

Deleting it will not reliably do the job. In the Anthropic Terraform provider's `anthropic_beta_bedrock_agent` resource (a Managed Agents agent on Amazon Bedrock), `tools.agent_toolset_20260401.default_config.enabled` is an optional Boolean that sets whether tools are enabled and available to Claude by default. It defaults to true if not specified. However, removing it from the configuration keeps the current value, although editing or moving the list entry can reset it.

Tomasz gets a predictable result by stating the value he wants:

```terraform
tools = [{
  agent_toolset_20260401 = {
    default_config = { enabled = true }
  }
}]
```